Tomás runs an automated grader over his Q&A system and notices that the score has dropped, yet every verdict he reads says the answer passed. The recorded end-to-end evaluation in the Claude Cookbook guide "Retrieval augmented generation" (July 2, 2024) showed the same symptom. There, Claude 3.5 Sonnet judged Claude 3 Haiku's answers and returned XML with an `<explanation>` and an `<is_correct>` tag.

On two questions the log showed "XML parsing error: mismatched tag". In both cases the judge's explanation quoted literal tags such as `<thinking>`, `<answer>` or `<examples>`. Reported accuracy fell from 1.0000 after 10 questions to 0.9000 after 20, although the judge wrote `<is_correct>true</is_correct>` for all of questions 11 to 20. That gap equals two questions, matching the two errors.

Before blaming retrieval, Tomás should search his log for parsing errors and compare the computed score with the judge's raw verdicts.